**Doesn't Claude Code already tell Claude Opus 5 when to delegate? I figured my custom system prompt could skip that.**

It does so in only one case. On Claude Opus 5, Claude Code supplies its own delegation instruction, guidance on handing work to helper agents called subagents, only when you use its `claude_code` system prompt preset. With a custom system prompt, or with none at all, that instruction is absent and you should write one yourself. For example:

```text
Delegate to a subagent only for large tasks that are genuinely independent and parallelizable, such as a wide multi-file investigation. Do not delegate work you can finish yourself in a handful of tool calls, and do not use subagents to verify or double-check your own work. If one subagent can complete the task, use one rather than several, and keep spawn counts low.
```